**Q: I've just been handed Claude Tag administration. What am I actually responsible for deciding?**

Running Claude Tag, which is Claude working in your Slack channels, comes down to six decisions:

1. **Where it lives:** the paired workspace and the channels it works in.
2. **Who steers it:** Owners hold the admin controls and, on Enterprise, can share most of them through a custom role. Channel members shape their own channel.
3. **What it can touch:** repositories, credentials, connections and plugins, organized into access bundles scoped to different levels.
4. **How it behaves:** ambient or mention-only, plus written instructions.
5. **What it remembers:** channel and workspace memory that you can open, edit and delete.
6. **What it costs:** a monthly ceiling for the organization and a limit per channel.

When a question comes up later, first identify which decision it touches.